Notes before a tool call are remarks that Claude writes ahead of a `tool_use` block in a Messages API response, such as "I'll start with the product record." With `claude-opus-5-6` using adaptive thinking and tools, such a note arrives as a text block. The exception is a note that is a progress update, which arrives as thinking. A program that labels blocks by type prints it under one label or the other accordingly.